**When an MCP client sends more than the server asked for**

Extra data on a retry is meant to be disregarded. If a Model Context Protocol (MCP) server requested a GitHub username through `elicitation/create` and the client's retry also contains parameters the server never expected, the server SHOULD pass over whatever is unrecognized or unneeded. This guidance belongs to the error handling rules of the Multi Round-Trip Requests (MRTR) pattern in specification version 2026-07-28, and it applies to the `InputResponses` object, which holds the client's answers to the server's requests.